**Q: Embedding similarities and BM25 scores aren't the same kind of number. Does the Cookbook's hybrid search just add them up?**

It ignores the raw scores. The Claude Cookbook guide "Enhancing RAG with contextual retrieval" (September 13, 2024) uses weighted Reciprocal Rank Fusion, which scores a chunk by its position in each ranked list. In the Python function `retrieve_advanced`, `ranked_chunk_ids` is the semantic list and `ranked_bm25_chunk_ids` is the keyword list:

```python
score = 0
if chunk_id in ranked_chunk_ids:
    index = ranked_chunk_ids.index(chunk_id)
    score += semantic_weight * (1 / (index + 1))
if chunk_id in ranked_bm25_chunk_ids:
    index = ranked_bm25_chunk_ids.index(chunk_id)
    score += bm25_weight * (1 / (index + 1))
```

A chunk missing from one list gets no term for that list. With the default weights of 0.8 (semantic) and 0.2 (BM25), a chunk ranked first semantically and second by BM25 scores 0.8 + 0.1 = 0.9.